Priya keeps the books for a landscaping firm that pays month by month for a Claude Team plan. Three seasonal staff finished their contracts mid-month and were removed from the plan. In her spreadsheet she has been estimating the month's cost by counting how many people used Claude on each day, and her figure comes out lower than the actual charge.

Her method does not match how the bill works. A monthly Claude Team plan is charged for the number of seats on the plan at the beginning of each billing cycle. Removing members in the middle of a cycle brings no immediate credit or refund; it only frees their seats for assignment to other team members. Priya should budget from the seat count at the start of the cycle, add any prorated charges for added members or seat upgrades, and treat the three vacated seats as open for reassignment.